**Timeline: Sourcegraph, Cody and Claude**

This sequence follows Anthropic's customer case study on Sourcegraph, a code intelligence company that builds tools for searching and navigating code across a whole codebase.

**2023: Cody is introduced.** Sourcegraph launched Cody, an AI coding assistant designed so that developers could write and understand code faster. Claude was there from the start: from its initial release, Cody let developers select Claude as the large language model powering its features.

**2024: The Claude 3 family arrives.** Sourcegraph made all three Claude 3 models, Haiku, Sonnet and Opus, accessible to developers on every Cody plan.

**After the Sonnet rollout: more suggested code is used.** Once Claude 3 Sonnet became the default model for Cody Free users, Sourcegraph saw its code insert rate climb by approximately 75 percent. That rate concerns the code that users take from Cody's suggestions and place directly into their files, and users were taking almost twice as much of it. The case study read this as an indication that code quality had increased.

**At the time of the case study: an experiment with new context.** Sourcegraph planned to expand Cody further and had launched an experimental project to bring additional context sources into its integrated development environment, with system monitoring metrics given as one example. The goal was to make Cody's code suggestions more accurate and more relevant. The improvement was expected to take advantage of the 200K context window, the span of input that a model can consider at once, which every Claude 3 model offered.